A price that belonged to some other model than the one a row actually selected was possible in older releases of Claude Code. Those releases also displayed Anthropic list prices to people working in gateway sessions or on Claude Platform on AWS. Both behaviors concerned the model picker that opens with `/model`, and both applied to versions earlier than v2.1.206.